# Access inventory for a security reviewer: EFS onboarding on Amazon Bedrock

Which grants, tokens and credentials come into play when a platform connects an end customer to Enterprise Frontier Safeguards (EFS) on Amazon Bedrock? EFS stores retained Claude prompts and responses in customer-controlled storage. This inventory covers four items.

**1. Bucket and key policies.** The party holding the S3 bucket and KMS key creates them following AWS's instructions, in the Region where the end customer's Bedrock project will be created. In both policies, `aws:SourceAccount` is the platform's AWS account ID, even when the end customer owns the bucket. The holder also configures S3 event notifications for `review-cases/` and `review-notices/` so that every Safety Case gets noticed.

**2. Role access to a customer-held bucket.** The end customer gives the platform's AWS role `s3:GetObject` and `s3:PutObject` on `amazon-bedrock-retention-storage-validation/*` and no other path, plus `kms:GenerateDataKey` and `kms:Decrypt` on the key. The purpose is to let the platform save the bucket on the project.

**3. Project application token.** AWS issues it per project, and it lasts roughly an hour:

```bash
aws bedrock start-trusted-access-program-project-application \
  --program-identifier anthropic-efs \
  --project-identifier "$PROJECT_ID" \
  --region us-east-1
```

The `applicationToken` in the response goes into an environment variable, `APPLICATION_TOKEN`, and is then used for the link.

**4. Anthropic credential for the link.** Joining the project to the customer's user profile requires a credential belonging to an Organization Admin. The request is `POST /v1/user_profiles/{profile_id}/providers/aws/bedrock_workspaces`, carrying `workspace_arn` and `application_token` in its body and the beta header `anthropic-beta: user-profiles-bedrock-workspaces-2026-10-21`. Reviewers should expect a custom request in the code, as the SDK offers no method for this endpoint.